**Turning a button press into a running job**

Farm managers using a crop-records dashboard will soon see a "Reconcile harvest logs" button. The assistant's definition and its cloud workspace already exist; what the developer lacks is the call that begins one piece of work.

In Claude Managed Agents that unit is a session, which combines an existing agent (model, system prompt, tools) with an environment. The Python SDK starts one like this:

```python
session = client.beta.sessions.create(
    agent={"type": "agent", "id": agent.id, "version": agent.version},
    environment_id=environment.id,
    async_tools={"type": "enabled"},
)
print(session.id, session.status)
```

The `agent` dictionary names the agent and its version, `environment_id` takes the `env_...` identifier, and `async_tools` is set to `{"type": "enabled"}`. The returned object has `id` and `status` fields, which the dashboard can record beside the farm's request. The button handler creates only the session; creating the agent stays out of the request path.